**Executing custom tools while following a Claude Managed Agents session**

Two activities must overlap in an async Python app: the SDK's beta tool runner executing custom tool calls, and your coroutine (called `follow_session` here) streaming events until the turn ends. Start the runner in the background, await your coroutine, then cancel the background task. The construct holding them together is `asyncio.TaskGroup`, which requires Python 3.11 or later.

```python
# inside an async function; run_tests is decorated with @beta_async_tool
client = AsyncAnthropic()
runner = client.beta.sessions.events.tool_runner(session.id, tools=[run_tests], max_idle=None)
async with asyncio.TaskGroup() as group:
    running = group.create_task(runner.until_done())
    await follow_session(client)
    running.cancel()
```